Claude Fable 5.2 at `high` effort made 463 attempts in Anthropic's SWE-bench Pro run. The 16,384-token cap per turn cut off 8 of them, and cut-off attempts were scored as failures; at `low` effort the cap cut off none. One more `high` attempt was halted by a safety monitor in the evaluation environment before finishing. It was also counted as a failure, although the changes it had made up to that point passed the tests. Leaving that attempt out would give 96.5% for `high`.